**Is there a way to pull our team's Claude Code usage into our own dashboard with code?**

Yes. The Claude Code Analytics API, also called the Claude Code Analytics Admin API, returns usage and productivity metrics for the Claude Code users in your organization, aggregated by day. It exists so that organizations can study developer productivity and feed custom dashboards. There is one endpoint to call on the Claude API:

```text
https://api.anthropic.com/v1/organizations/usage_report/claude_code
```

The endpoint belongs to the Admin API, so it needs organization-level credentials such as a Console Admin API key. If your organization runs on Claude Platform on AWS, this API isn't the route; Claude Code usage appears on the **Usage** page in the Claude Console there.